Suppose a team discovers that its agent rebuilds the system prompt on each turn, rewrites the code to be append-only, and deploys it to all users at once. Sessions that began before the deploy can still break. If the corrected code sends a `system` or `tools` value that differs from what those sessions last sent, the Claude API treats it as a change to their history. The mechanism that catches this is the preserved-thinking prefix check, which validates a replayed thinking block against everything that came before it. Any ordinary release touching those two fields carries the same risk.